Late on a Friday, Kofi writes a Go cleanup command for records that his team created at `/v1/dreams` on the Claude API. He guesses at a method named `Delete`, and the build fails.

No such method exists on the beta Dreams service of the Anthropic Go SDK (anthropic-sdk-go). Its methods are `New`, `Get`, `List`, `Archive` and `Cancel`, without `Delete` or `Update`. The two actions Kofi can take on an existing dream are `client.Beta.Dreams.Cancel`, which calls POST /v1/dreams/{dream_id}/cancel, and `client.Beta.Dreams.Archive`, which calls POST /v1/dreams/{dream_id}/archive. Each takes the dream ID plus its own params struct and returns `*anthropic.BetaDream` and an error.

```go
// client is an existing SDK client
cancelled, err := client.Beta.Dreams.Cancel(ctx, dreamID, anthropic.BetaDreamCancelParams{})
archived, err := client.Beta.Dreams.Archive(ctx, dreamID, anthropic.BetaDreamArchiveParams{})
```